Claude subscribers who were on Max 20x do not need to sign up again or switch plans by hand, and they keep paying the same price. Their subscription transfers automatically because Anthropic renamed the plan. The new name for Max 20x is the Ultra plan, a paid Claude subscription for individual consumers.